The box-office software team at a regional theater adds a job that lists who is grouped how in the company's Claude setup. Its first run prints:

```text
Missing required scopes. Got: ['read:compliance_user_data'] Needed one of: ['read:compliance_org_data', 'read:org_audit']
```

This 403 `permission_error` comes from the Compliance API. It appears when a key lacking the scope `read:compliance_org_data` calls an organizations, roles, groups or effective-settings endpoint, or the Security posture endpoint.

The key's prefix points to one of two common causes. With `sk-ant-api01-...`, the key is a Compliance Access Key that was created without the scope. With `sk-ant-admin01-...`, it is a Console Admin API key, and one created on the Admin keys page in the Claude Console is unable to hold the scope. The remedy is the same in both cases: create a new Compliance Access Key, select `read:compliance_org_data`, and resend the request with it.